Sometimes Claude needs to respond mid-conversation to a new log entry, a changed file, or a status that is being polled. Claude Code supports this by running a background command and passing its output to Claude line by line. A WebSocket can serve as the input too, with each message that arrives counted as an event. Both approaches belong to the `Monitor` tool.